**Reference: the eleven tools of the Tomba MCP Server**

The Claude marketplace lists a plugin called Tomba MCP Server, described as an MCP server for the Tomba email finder and verification API. Its listing names eleven tools and gives no individual descriptions for them. The grouping below follows only the wording of the tool names.

| Name pattern | Tools | Count |
|---|---|---|
| Begins with `email_` | `email_finder`, `email_verifier`, `email_enrichment`, `email_count` | 4 |
| Begins with `phone_` | `phone_finder`, `phone_validator` | 2 |
| Other names ending in `_finder` | `author_finder`, `linkedin_finder`, `similar_finder`, `technology_finder` | 4 |
| Ends in `_search` | `domain_search` | 1 |

Six of the eleven names end in `_finder` once `email_finder` and `phone_finder` are counted with the four others. The checking tools use different words for email and phone: the email tool is `email_verifier`, and the phone tool is `phone_validator`.

By the listing's account, the server integrates with the Tomba.io API so that it can provide tools that find and verify email addresses, enrich contact information, and discover phone numbers. Several tool names echo that account. Finding and verifying addresses match the words in `email_finder` and `email_verifier`, enrichment appears in `email_enrichment`, and phone numbers appear in `phone_finder` and `phone_validator`.